Settings file or environment variable: which should hold the email configuration of self-hosted Claude Managed Agents? On Docker Compose and on Kubernetes, the answer is the settings file for the SMTP host, port, sender, recipients, username and console address, and the environment for the password alone. That holds even though each setting has an environment variable of its own. The file keys `mail.host` and `console.url`, for instance, correspond to `CMA_MAIL__HOST` and `CMA_CONSOLE__URL`.